Some questions take several searches, each building on the ones before it. Anthropic describes a mode in the Claude apps that works this way: Claude picks the next thing to look into, examines the question from various angles without being told to, and goes through unresolved points in a systematic manner. Anthropic says Claude "operates agentically" in this mode, which it launched on April 15, 2025 under the name Research.